**Q: Can you give me the full list of `platform_workflows_` tools in the Elastic Cloud Serverless plugin for Claude?**

The Elastic Cloud Serverless plugin, listed in the Claude marketplace, has seven tools with that prefix:

```
platform_workflows_get_connectors
platform_workflows_get_examples
platform_workflows_get_step_definitions
platform_workflows_get_trigger_definitions
platform_workflows_get_workflow
platform_workflows_validate_workflow
platform_workflows_workflow_execute_step
```

Five of them are "get" tools, named for connectors, examples, step definitions, trigger definitions and a workflow. The other two are named for validating a workflow and executing a step. Watch the spelling of the last one: `platform_workflows_workflow_execute_step` has "workflow" again after the prefix. These seven sit alongside 14 `platform_core_` tools in the plugin's list of 21.